**I'm picking up a Claude eval hill-climb after a break and have lost track of where it stands. What's the quickest way to catch up?**

Read `narrative.md`. The `/claude-api hillclimb` loop keeps this file current after each scored round, with the per-round status table on top and a short paragraph on which variant is winning and why.

How you view it depends on your report tooling. The full eval report viewer renders the file in its NARRATIVE panel. Without the full viewer, open `narrative.md` directly. In both cases the state of the run fits in one screen at any point, which serves you as the user and also a resumed session that needs to learn where the loop stands.